**Which origin should my page allow for postMessage with Zoom Phone Smart Embed? My own domain?**

Not your own domain. The Zoom Phone reference in the partner-built Zoom plugin for Claude says to set the allowed postMessage origin to `https://applications.zoom.us`. The variable that holds it is `ZOOM_PHONE_SMART_EMBED_ORIGIN`, which the reference marks as recommended:

```
ZOOM_PHONE_SMART_EMBED_ORIGIN=https://applications.zoom.us
```

Unlike most keys in that reference, this one isn't looked up in Zoom Marketplace, because the reference states the value directly. Approved domains for Smart Embed are a separate matter and are configured in the Marketplace app settings.